User profiles on the Claude API address traffic from end customers, the customers who use Claude through a company's product or platform. One example is a support chatbot that the users of an app talk to. Another is API access that a company resells to developers, such as through a gateway. In each case the requests arrive under the company's organization, and user profiles let Anthropic tell them apart by end customer.